# Briefing for Procurement and Product Teams: Four Points on AI Vendor Contracts

**Subject:** guidance in the `vendor-ai-review` skill, part of the `ai-governance-legal` plugin in Anthropic's claude-for-legal GitHub repository. The skill checks vendor AI terms against a company's governance positions, and its output is a draft for attorney review.

**Get the training position on paper.** According to the skill, most people overlook the clause on whether a vendor may train on customer data. For a company holding confidential or sensitive data, that clause is almost always the most important term. Neither a vendor's reputation nor past dealings with it settle the matter; written confirmation does.

**An acceptable use policy answers a different question.** An AUP restricts the customer. It does not say what the vendor may do. If the AUP review comes back clean, the data use and liability terms still have to be read.

**Plan for the renewal.** A company may be in an unfavorable agreement with a vendor that refuses to reopen it mid-term. The skill treats renewals as leverage points and tells Claude to record the gaps now and flag them for renewal. Procurement should expect a flag saying that the renewal should not close without an AI addendum that addresses the listed gaps.

**Builders should bring the roadmap.** A builder is a company that uses a vendor's model as the foundation of what it offers. In that case the vendor's terms also govern what the company can provide to its own customers, and some terms prohibit certain downstream uses. The skill says to test use restrictions against the product roadmap, since a check against current internal workflows alone is not enough.